Rafael is preparing the environment where his team's Claude Code sessions run. The sessions reach outside hosts through the company's self-hosted Agent Proxy, and he was told they must trust the proxy's certificate authority. His plan is to copy the proxy's whole CA file into every session.

That file holds more than sessions need. The interception CA is a single PEM file with a CA certificate and its unencrypted RSA private key. The proxy uses this CA to sign a certificate for every host that a session reaches. What a session trusts is therefore the CA's certificate, not its key.

Rafael gives sessions only the certificate part. The combined file is for the proxy, at the path in `SELF_HOSTED_AGENT_PROXY_CA_FILE`, readable by the proxy's account.